What JSON yields a `claude-opus-5-6` agent with its toolset on, the `auto` permission policy, and no `bash` or web tools? In Claude Managed Agents (beta header `managed-agents-2026-04-01`), three top-level fields are enough, and the result below is named `Restricted Agent`:

```json
{"name": "Restricted Agent", "model": "claude-opus-5-6", "tools": [{"type": "agent_toolset_20260401", "default_config": {"enabled": true, "permission_policy": {"type": "auto"}}, "configs": [{"name": "bash", "enabled": false}, {"name": "web_fetch", "enabled": false}, {"name": "web_search", "enabled": false}]}]}
```

This body goes to `POST /v1/agents`. With `auto`, a tool call may wait for approval. The reply is `deny` if nobody is watching, and never a blanket `allow`.